**Turning a company's Claude Code plugins on for everyone centrally**

In a rollout without an administrator, every Claude Code user has to add the company's plugin marketplace and install its plugins by running commands. An administrator who controls managed settings can register the marketplace and enable its plugins for the whole company, and can decide the update behavior in the same place. The settings involved are `extraKnownMarketplaces` and `enabledPlugins` for registration and enablement, plus `autoUpdate` for background auto-update.